**Resumable Messages support by model family**

Resumable Messages, the Claude API beta that lets one assistant turn span several requests, works with these models:

- Opus: `claude-opus-5-6`, `claude-opus-5-5`, `claude-opus-5`, `claude-opus-4-8`
- Sonnet: `claude-sonnet-5-6`, `claude-sonnet-5-5`, `claude-sonnet-5`
- Haiku: `claude-haiku-5-5`
- Fable: `claude-fable-5-2`, `claude-fable-5-1`, `claude-fable-5`
- Mythos: `claude-mythos-5-2`, `claude-mythos-5-1`, `claude-mythos-5`

All five families are represented. Opus has the most entries, and Haiku has a single one.